A chief of staff writes many messages for colleagues each week, and her company has a preferred format for each kind. She wants to know whether there is a model for teaching Claude those house formats, and which kinds of message it covers.

Anthropic's Agent Skills page shows an example skill named internal-comms. Agent Skills are reusable capabilities built from files and folders, and this one is for writing internal communications in the formats a company likes to use. Its "When to use this skill" list has seven entries:

- 3P updates (Progress, Plans, Problems)
- Company newsletters
- FAQ responses
- Status reports
- Leadership updates
- Project updates
- Incident reports

The skill's description field tells Claude to use it whenever asked to write some sort of internal communications, so her weekly team updates and project notes fall within its scope.